A regional dealmaker profiles a family-owned manufacturer with no listed shares and worries that half the page will be thin. Her colleague, covering a serial acquirer with many partners, has the opposite worry: too much material.

S&P Global's tear-sheet skill, in the GitHub repository anthropics/financial-services, addresses both in the formatting notes of its Investment Banking / M&A reference. For private companies, the header, business overview, financials and relationships form the core of the tear sheet, and other sections may be sparse.

For the crowded case, the reference asks for "two-page discipline." It tells Claude to estimate the page count before rendering the document. If Business Relationships and M&A Activity together will exceed one full page, Claude is to start cutting per the cut order, the fixed sequence that begins by omitting the Ownership Snapshot.